**Worked example: rewriting an onboarding summary from Python in Go**

An internal tool reads the organization's details and then visits each member, using the Claude Admin API (the beta `organization` namespace of the SDKs, in releases from August 26, 2026 on). The original is Python:

```python
org = client.beta.organization.retrieve()

for user in client.beta.organization.users.list(limit=10):
    print(f"{user.id}: {user.email} ({user.role})")
```

**Step 1: work out what the original does.** In the Python SDK, `limit=10` is the page size, and the iterator keeps requesting pages, so an organization with 47 members prints 47 lines. The same number behaves differently elsewhere. A curl request to `GET /v1/organizations/users?limit=10` brings back one page, and the `ant` CLI's `--limit` caps the results of its member, invite, workspace, workspace-member and API-key lists. A faithful port therefore has to read all pages.

**Step 2: rename the organization call.** Python's `retrieve()` is spelled `client.Beta.Organization.Get(ctx)` in Go.

**Step 3: replace the keyword argument.** Go uses typed params named on the pattern `anthropic.BetaOrganizationUserListParams`, and the `Limit` field is filled with `anthropic.Int(10)`.

**Step 4: rebuild the loop.**

```go
users := client.Beta.Organization.Users.ListAutoPaging(ctx, anthropic.BetaOrganizationUserListParams{Limit: anthropic.Int(10)})
for users.Next() {
	user := users.Current() // ...
}
if err := users.Err(); err != nil { /* handle */ }
```

`ListAutoPaging` supplies the automatic page fetching that Python's iterator provided. `users.Next()` advances, `users.Current()` returns the member at hand, and the closing `users.Err()` check has no visible counterpart in the Python listing, which makes it the line most easily lost in translation.